**Can a Claude Code session see the secret my self-hosted runner starts with? I assumed the Agent Proxy kept credentials away from sessions.**

A session can read that secret. Behind the self-hosted Agent Proxy (public beta), each Claude Code session runs under the same user as the runner, which gives it access to the secret the runner starts with. The runner's environment, and any file readable by that user, may be within its reach too. This matters because some tokens on the runner are valid without the proxy, among them that startup secret and some of the session's own tokens.

Two measures address it: leave the runner egress rule in place, and limit the runner's privileges, its secrets and its access to the host.